**Same mishap, two different messages**

Rosa supports a team of developers. Two of them closed their laptops while Claude Code was connecting to an MCP server. One saw `MCP server "<name>" connection timed out. Your computer went to sleep or its clock changed while connecting.` The other saw only a timeout measured in milliseconds. Rosa wonders whether she has two separate problems.

The Claude Code version can account for the difference. Before v2.1.307, Claude Code showed a timeout message such as this one instead of the message naming sleep or a clock change:

```text
MCP server "<name>" connection timed out after <N>ms
```

So Rosa checks which version each developer runs. On a version older than v2.1.307, a timeout during a forward jump of the system clock carried this plainer wording, with no mention of sleep or the clock.